**Keeping Claude Science conversations**

Copying a project's folder out of the Claude Science data folder doesn't capture conversations, since they are stored outside it. In the Claude Science desktop app, now closed, a single conversation can be saved as a JSON file. Artifacts have their own route, the **Download** option. Anyone who wants every conversation to remain available in the app should delete neither the app's data folder nor the folder that **Settings > Storage > Data location** displays.